A computer science student reads that she should press Page Up to look back through her conversation with Claude, then stares at her MacBook, which has no such key.

She is using fullscreen rendering in Claude Code, the research-preview mode (switched on with `/tui fullscreen`) in which the app does its own scrolling. On keyboards that lack dedicated `PgUp`, `PgDn`, `Home` or `End` keys, she holds `Fn` and presses an arrow key:

| Press | Sends |
| :- | :- |
| `Fn+↑` | `PgUp` |
| `Fn+↓` | `PgDn` |
| `Fn+←` | `Home` |
| `Fn+→` | `End` |

So `Fn+↑` takes her half a screen up and `Fn+↓` half a screen down. One combination fails: `Ctrl+Fn+→`, the MacBook way of typing the `Ctrl+End` jump to the latest message, doesn't reach Claude Code on macOS.